**An entry stuck with only `skills` pending**

An admin tracking a Claude Desktop move from a cloud provider to Claude Enterprise may find that an entry in `history-import-status.json` remains `in_progress`, with `skills` as the single unrun step in `pending`. The user's cloud-provider folder, the Claude (third-party) folder, may even be empty of chats and sessions. The entry counts as finished when the organization has a non-HIPAA reason, such as customer-managed encryption keys or zero data retention, that locks off the setting named **Skill and plugin security scanning**.